`SDKSessionStateChangedMessage` carries Claude Code's report of the session's state in the TypeScript Agent SDK. It has `type: "system"` and `subtype: "session_state_changed"`, and a host receives it only after setting the environment variable `CLAUDE_CODE_EMIT_SESSION_STATE_EVENTS=1`. The same state can be reported more than once, so each message tells the host what the state is now and doesn't necessarily mark a transition.

```typescript
type SDKSessionStateChangedMessage = {
  type: "system";
  subtype: "session_state_changed";
  state: "idle" | "running" | "requires_action";
  uuid: UUID;
  session_id: string;
};
```